One word comes back whenever a podcast app's transcript-fetching function hits its provider's quota: `"failed"`. The assistant, which uses `claude-opus-5-6` on the Claude API, receives the same word for a quota problem, a bad episode ID and an outage.

The app already reports these correctly in form, as a `tool_result` block (the reply to Claude's tool call) with `is_error` set to `true`. The wording is what needs work. An instructive message says what went wrong and what Claude should try next:

```json
{
  "type": "tool_result",
  "tool_use_id": "toolu_01A09q90qw90lq917835lq9",
  "content": "Rate limit exceeded. Retry after 60 seconds.",
  "is_error": true
}
```

That text gives Claude the context to recover or adapt without guessing. A bad ID deserves its own message, such as "Episode not found. Search by title first." Because Claude might call again, the loop still needs a retry limit.